## Treating a filename from Claude as untrusted

Whatever location Claude names in a tool call was generated by the model, so it deserves the same suspicion as any outside input. A `write_file` tool in a Python application on the Claude API might receive an absolute location far from the working directory, and the input would still satisfy `{"type": "string"}`. Writing should happen only after the location is shown to lie under a fixed project root. This step is path validation, and it comes in addition to schema validation.

```python
from pathlib import Path

ROOT = Path.cwd().resolve()

def inside_project(path):
    return (ROOT / path).resolve().is_relative_to(ROOT)
```